Working with the rows of a data table maps to four tool names on the Claude marketplace: `canvas_data_table_create_rows`, `canvas_data_table_query_rows`, `canvas_data_table_update_rows` and `canvas_data_table_delete_rows`. Columns get another four, namely `canvas_data_table_create_column`, `canvas_data_table_list_columns`, `canvas_data_table_update_column` and `canvas_data_table_delete_column`. All eight are found in the tool list of the Zoom Canvas listing, which says that Claude can manage data tables when connected to Zoom Canvas.